**Q: What's `api.wif.workspaceId` for in the MCP tunnels Helm setup, and when must I fill it in?**

It carries the workspace ID at deploy time, and you need it when the MCP tunnel uses programmatic access (Workload Identity Federation) and was created in a workspace other than your organization's default. The Docker Compose equivalent is `ANTHROPIC_WORKSPACE_ID`.

Passing the ID is only half of the setup. The Tunnels API authorizes against the workspace memberships of the federation rule's service account, so that service account must also be added to the tunnel's workspace. For a tunnel in a workspace called "analytics", you would add the service account to "analytics" and then set `api.wif.workspaceId` to that workspace's ID. MCP tunnels on Claude Platform are in research preview.